A film-festival scheduling assistant lets programmers argue over lineups for weeks in one thread, with Claude shortening the older discussion automatically. In the project's handover notes, a departing engineer has written a single cell for this behavior: "data handling: eligible". A colleague asks, "Eligible for what?"

The behavior is threshold compaction, a Claude Messages API beta on select models that summarizes older context at a token threshold. Its data handling has two separate statuses, and they disagree. Under zero data retention, the status is "Eligible", with restrictions that apply to Covered Models. Under HIPAA, the status is "Not eligible".

Both statuses cover `/v1/messages` with `context_management`, where the `compact_20260112` edit goes. The notes need two cells, one for each status, and the zero data retention cell must keep the Covered Models restriction.